Two runs of an always-on agent, meaning two of its periods of work, can repeat the same task or overwrite one another if they proceed together. Anthropic's November 13, 2026 guide "Building always-on agents" prevents this by allowing a single active worker, the service that starts runs, for each event inbox. A new event arriving while a run is underway can be held for the following run, merged into the one in progress, or handled by interrupting and restarting.